**How to connect an AKS workload to the Claude API in the Claude Console**

Workload Identity Federation (WIF) lets a pod on Azure Kubernetes Service (AKS) call the Claude API by trading a Microsoft Entra ID token for a short-lived Anthropic access token. Once Entra Workload Identity is running on the cluster, Anthropic needs three resources: a federation issuer (the record of your Entra tenant's token issuer), a service account, and a federation rule that matches the token's claims.

1. Open the Workload identity page in the Claude Console at `platform.claude.com/keys/workload-identity`.
2. Click **Connect workload** and pick the **Microsoft Entra** tile. The wizard creates all three resources. If you prefer, send the same values to the Admin API.
3. Check the **Token issuer** selector. It starts on v1, a default meant for tenants whose existing registrations emit v1.0 tokens. If your tokens are v2.0, change it to **v2.0 (login.microsoftonline.com)**.
4. Use discovery mode, since Entra publishes an OIDC discovery document at the tenant-specific issuer URL.

The resulting issuer for a v2.0 tenant looks like this:

```json
{
  "name": "azure-prod-tenant",
  "issuer_url": "https://login.microsoftonline.com/<TENANT_ID>/v2.0",
  "jwks": { "type": "discovery" },
  "max_jwt_lifetime_seconds": 7500
}
```

One issuer record covers one Entra tenant, so federating a second tenant means registering a second issuer.

The wizard's Microsoft Entra tile sets `max_jwt_lifetime_seconds` to `7500`, slightly more than two hours. On the AKS path the Entra token comes from a `client_credentials` grant, and such tokens last a random 60 to 90 minutes by default, which fits inside that limit.